While asking for a briefing on a prospect, a sales director adds in passing, "we sell data analytics to banks." She wonders whether that remark will shape the document or be ignored. The tear-sheet skill in the S&P Global partner-built plugin (GitHub: anthropics/financial-services) tells Claude to listen for context that a user provides naturally and to use it.

The skill names three kinds of volunteered detail: who the acquirer is ("we're looking at this for our platform"), what the user sells, and who the likely buyers are ("this would be interesting to Salesforce or Microsoft"). Such context goes into the relevant synthesis sections, which the skill lists as Strategic Fit, Conversation Starters and Deal Angle. There is one limit: Claude is told not to prompt for this information, only to use it if offered.